**A footnote about noise at the bottom of the page**

*I added one disclaimer under the tables of my Claude API hillclimb page (the extra one, not `report.html`): "small differences may be random." All gains are bold. Enough?*

No, on both counts. A hillclimb compares variants of an app by eval score, and the noise statement has to sit right beside the score it qualifies. Print the interval there, or the plain words "within noise". Emphasis is earned the same way: colour and bold are reserved for changes that clear noise. Go through your bold gains and return any that fall within noise to plain text, with the interval or the phrase next to them.